Trading Comps is the peer-valuation table in the Investment Banking / M&A tear sheet defined by the tear-sheet skill of S&P Global's partner-built plugin, in the GitHub repository anthropics/financial-services. It shows valuation multiples alongside operating metrics. Its four rows are EV/Revenue (NTM), EV/EBITDA (NTM), Revenue Growth % and EBITDA Margin %, where EV is enterprise value and NTM marks a forward, next-twelve-months figure. There is a column for the company, one for each comparable company, and a Peer Median. The skill's reasoning is that bankers use these numbers together and do not read multiples in isolation.